**Members with no matching invite**

*Reconciling data from the Admin API, and a few people in our Claude Enterprise member list have no accepted invite that I can find. I thought an invite was the only way in?*

An invite is one of two routes. A person becomes a member of a Claude Enterprise organization either by accepting an invite or through the organization's single sign-on, where that is configured. If your organization has single sign-on set up, that route can account for members who never accepted an invitation.

For the reconciliation, treat `GET /v1/organizations/users` as the list of who is a member. `GET /v1/organizations/invites` tracks invitations and their status (`pending`, `accepted` or `expired`). Both reads work with the `read:members` scope on an Enterprise Admin API key.